Beatriz runs long cleanup jobs in Claude Code with routine approvals switched off. She knows that a plain command to wipe her home directory would still stop and ask. Her question is whether it also asks when the same deletion appears in a command that uses shell substitution.

Since Claude Code 2.1.208, it does. That release made catastrophic removals prompt when they appear in commands containing `$(…)`, backticks or `<(…)`. The changelog's example of a catastrophic removal is:

```bash
rm -rf ~
```

The prompt appears both under `--dangerously-skip-permissions` and in auto mode, and it matches what the plain form of the command already triggered. On 2.1.208 or later, Beatriz is asked before such a removal runs in either mode, whether the command is plain or contains one of those three constructs.